**`ZOOM_ACCOUNT_ID` for Zoom RTMS**

`ZOOM_ACCOUNT_ID` is a standard `.env` key in the RTMS reference of the partner-built Zoom plugin for Claude, part of the GitHub repository anthropics/knowledge-work-plugins. The reference states that it is required in Server-to-Server (S2S) OAuth mode and that it is used for account-level RTMS token grants. Its value is found in Zoom Marketplace under the Server-to-Server OAuth app credentials.

```
ZOOM_ACCOUNT_ID=
```